**Handoff note: taking over a hill-climb that is already running**

Marta, you are inheriting the `ticket-triage` flow while I am away. It runs under the claude-api skill's `/claude-api hillclimb` workflow, which changes the app, reruns a fixed eval and records each variant in a `vN/` folder. Everything lives in `.claude/hillclimb/ticket-triage/`.

Round 4 was still running when I left, so please check on it before you touch the report. The HTML report is regenerated every round together with the status table, and the builder may run only once that round's eval runner has exited. If you build while results are still being appended, v4 is scored on whichever cases happen to have landed. The full viewer marks such a variant with a partial `N/M cases` badge. The lite report gives no badge and simply lists a smaller case count, which is easy to overlook. Neither version should be published.

Which builder you use depends on what is installed. Take `shared/evals/report/build-report.mjs`, the full viewer, when that file is on disk, and fall back to `shared/evals/report/build-report-lite.mjs` when it is absent. Both paths are relative to the skill's base directory, and both run with `node` or `bun`:

```bash
SKILL_DIR=/path/to/claude-api   # the skill's base directory
BUILDER="$SKILL_DIR/shared/evals/report/build-report.mjs"
[ -f "$BUILDER" ] || BUILDER="$SKILL_DIR/shared/evals/report/build-report-lite.mjs"
node "$BUILDER" .claude/hillclimb/ticket-triage/
```

You have nothing to prepare for the builder. It reads what the round already wrote: `summary.json`, `results.jsonl`, the `traces/` directory and the `change.*` files. Once v4's runner has exited, those files are the whole input.